SEP-2567 (created 2026-03-11, Final), the Model Context Protocol proposal that removes sessions, does not mechanically break stdio MCP servers that hold process-lifetime state in their default deployment. Such servers never had the `Mcp-Session-Id` header, so dropping it does not affect them. The proposal still says that they SHOULD NOT rely on process-lifetime state and SHOULD migrate to explicit state handles, which are server-minted IDs that a tool returns and the model passes into later tool calls.